**Settings Error in Claude Code**

A Settings Error is what Claude Code reports when a user, project, or local settings file contains invalid JSON or a value the schema rejects. Settings files are strict JSON, so a `//` comment or a trailing comma is enough to cause one. At the start of an interactive session, Claude Code shows a dialog with three choices: fix the file with Claude's help, exit, or continue without the broken settings. A `claude -p` run shows no such dialog.